**From house setup to disclosure schedule in Claude Cowork**

To give Claude a team's request list and prior memo through a house interview, plus a separate pass for the context of each deal, run `/cold-start-interview`. To turn diligence findings into a disclosure schedule of material contracts that follows both the Material Contract definition and the schedule format in the purchase agreement, run `/material-contract-schedule`. These two skills are part of Claude Cowork's Corporate Legal plugin.